A construction-management app has sorted site photos with Claude for months, attributing all contractors' requests to one common identifier. Now a chat panel is shipping in the same app, and the quickest route is to reuse the request code, identifier included.

Under Enterprise Frontier Safeguards (EFS), that reuse isn't allowed. The photo sorter is classified as a non-promptable offering. On Claude Platform, one shared user profile marked as non-promptable can cover its end customers (the contractors), except those who store their own safety data and review their own Safety Cases. The chat panel is classified as promptable, and a promptable offering's traffic must not be sent under a shared user profile, even if one product has both kinds of offering.

Give the chat panel a single user profile per contractor, or two if that contractor serves Claude to its own customers, and send that ID on chat requests.